**How can my MCP server tell that the app calling Claude chose not to trace a particular request? I'd like to skip recording in those cases.**

Read the sampled flag in the trace context that arrives with the call. When your app's request to the Claude API has a `traceparent` header with the sampled flag off, the API still forwards a `traceparent` to your MCP server in `params._meta`, and it leaves the flag as it was. Your server can check that flag and decide whether to record its own spans.

This applies to servers connected through the Messages API's MCP connector or the Managed Agents MCP connector. For such unsampled requests, the Claude API emits no span of its own.